Where a stored floor layout came from is recorded in one line in Anthropic's claude-for-manufacturing plugin: the floor plan's file name, the first 12 characters of its sha256, the date it was received, counts of machines read and unlabeled shapes, and a yes or no for whether the legend was used. That line is `Drawing`, and it serves as provenance only. To keep the schematic's proportions at whatever width it is drawn, the layout also stores the drawing's width divided by its height, such as `1.60`, in the `Aspect` line.